**`ask_your_org_enabled` and `centralized_management_enabled`**

These two booleans come from the Claude Compliance API endpoint Get effective organization settings:

```
GET /v1/compliance/organizations/{organization_id}/settings
```

`ask_your_org_enabled` reports whether members can search across the organization's connected sources. In organization settings its label is "Ask your org", or whatever name the organization has given it. `centralized_management_enabled` reports whether the parent organization is enrolled in Centralized Management. Because it describes the whole parent organization, the endpoint returns it only to API keys that are not restricted to a single organization.